Source, timestamp and transformation logic accompany the normalized data that Claude receives when it answers a marketing question with this integration, and the data comes from hundreds of marketing sources. The flow begins with a marketer's question, which leads Claude to call the tools relevant to it, and ends with Claude reasoning over what came back and recommending a next step. The tools and the server that returns the data belong to the Supermetrics connector for Claude.